An application that knows a user as `usr_abc123` can record that identifier on the Claude Managed Agents (beta) vault that stores the user's MCP server credentials. The identifier goes into the `metadata` argument at creation time, next to a readable name in `displayName`. An ID beginning with `vlt_` identifies the resulting vault. The PHP SDK method for this step is `$client->beta->vaults->create`:

```php
$vault = $client->beta->vaults->create(
    displayName: 'Alice',
    metadata: ['external_user_id' => 'usr_abc123'],
);
```